**I fetched the workspace again and `safeguards_storage` comes back as `external`. That confirms EFS data is flowing to my bucket, right?**

It doesn't. For customer-owned storage in Enterprise Frontier Safeguards (EFS, in beta), neither reading the workspace back through the Admin API nor the bucket's `active` status shows that the attach has taken effect. The evidence is in the bucket: new objects arriving under `slab/` or `safeguards-data/slab/`. Keep to test requests with no sensitive data until 10 minutes after the first one arrives.

One exception applies. When another workspace already sends data to the same bucket, new objects don't show that this attach has taken effect. In that case, ask your Anthropic account team before you send real traffic.